A marketplace plugin in Claude Code may start enabled although its own manifest asks to start disabled. This happens when a user installs a different marketplace plugin that depends on it and the installed plugin starts enabled, because its marketplace dependencies then start enabled too. The manifest below belongs to such a dependency, `secrets-vault`. In that install scenario it starts enabled despite its `false` value for `defaultEnabled`.

```json
{ "name": "secrets-vault", "defaultEnabled": false }
```